A craft brewery's developer wants Terraform to own only two things about Claude in the company Slack: that it is on, and what it is told to do. She assumes that everything else will stay as colleagues left it.

That assumption fails with the Claude Tag resources, which use the beta Claude Tag API for Claude Enterprise organizations. Both the channel resource and the workspace resource require `settings`, and an apply clears whichever of `enabled`, `instructions`, `model`, `environment_id` and `guest_policy` is missing from it.

```hcl
resource "anthropic_beta_claude_tag_slack_workspace" "brewery" {
  id = var.workspace_id # the slws_ Claude Tag ID
  settings = {
    enabled      = true
    instructions = var.instructions
  }
}
```

Applying this clears `model`, `environment_id` and `guest_policy`. The workspace then inherits those three settings, and the values that it stored can't be recovered. Each of the five that she wants to keep belongs inside `settings`.